Which permissions should a developer request for a script that gives a sound-design plugin to one test team? The film studio has several linked Claude Enterprise organizations, and the person who issues keys wants an exact list.

A pilot rollout with the Plugins API involves two scopes on an Enterprise Admin API key. Finding the team's group ID with `GET /v1/organizations/rbac_groups` needs `read:rbac_groups`. Changing who can use the plugin, through `POST` or `DELETE` on `/v1/organizations/plugins/{plugin_id}/installation_settings/{target}`, needs `write:plugins`.

Where the key is created matters, because `write:plugins` acts only on the organization its key was created in. With linked organizations, the studio has two choices. It can create one key in the organization that holds the plugin and give it both scopes, or it can use a second key, created in that organization, for the setting changes.